Airmail MCP, the server that links Claude with the Airmail email client for macOS, has four tools devoted to aliases. Their names are list_aliases, create_alias, update_alias and delete_alias. Together they cover listing, creating, updating and deleting. All four appear in the tool list of the Airmail plugin in the Claude marketplace.